An administrator at an architecture firm removed an archived project from the folders Claude may use. An hour later, an engineer who is online and connected shows him that Claude can still read files there in a session opened that morning.

This is expected in Claude Desktop SSH remote sessions. When an administrator changes the `allowedWorkspaceFolders` list or its read-only entries, running sessions keep the old list, even while Claude Desktop is connected. The old list stays until Claude Desktop starts a new engine for the session; the engine is the Claude Code process that runs on the SSH host.

Being connected is therefore not enough for the edit to reach a session that is already running. If the administrator doesn't want to wait for Claude Desktop to start a new engine, he can end the old engine himself.